After adding every Anthropic address to her Google Cloud allow list, a developer of a language-tutoring app assumes the list is done. Her organization has domain-restricted sharing on, which limits IAM grants to the organization's members, and she is preparing a bucket for Claude's safety data.

One entry is still missing. Customer-owned storage in Enterprise Frontier Safeguards (EFS, in beta) keeps a workspace's Sealed Safety Data in her own bucket, encrypted by a Cloud KMS key. The project's own Cloud Storage service agent uses that key, so it needs allowing alongside Anthropic's seven accounts:

```text
service-123456789012@gs-project-accounts.iam.gserviceaccount.com
```

She replaces `123456789012` with her project's number. In the policy itself the address takes the `serviceAccount:` prefix:

```text
serviceAccount:service-123456789012@gs-project-accounts.iam.gserviceaccount.com
```

With domain-restricted sharing on, the full list therefore has eight accounts: seven from Anthropic and this one from her project.